**My approval handler for Claude Managed Agents waits for `session.status_idle` before it prompts anyone. Is that still reliable with async tools?**

No. Ordinarily, a call that needs approval, for example under the `always_ask` permission policy, makes the session emit `session.status_idle` with `stop_reason.type: requires_action` and pause until you send a `user.tool_confirmation` event.

Async tools change this. Only the call that asks for confirmation waits, and `session.status_idle` might not come. A handler that depends entirely on the idle event could therefore miss a pending request. Look at the tool-use events themselves: one whose `evaluated_permission` field is `"ask"` is a call that your `user.tool_confirmation` can answer, using that event's `sevt_...` ID as `tool_use_id`.